**Can I use server-side conversation threads on the Claude Messages API without the SDK's thread helper? I like plain `create` calls.**

Yes. Message threads (beta) let the Messages API keep a conversation on the server briefly, so later requests send only new messages. The feature is one request field, `thread`, so the ordinary beta call is enough. Use `client.beta.messages.create`, list `message-threads-2026-08-12` in `betas`, and include `thread` on each request of the thread. With cURL, send the `anthropic-beta` header instead of `betas`. In Python:

```python
reply = client.beta.messages.create(
    model="claude-opus-5-6", max_tokens=16000,
    messages=[{"role": "user", "content": "Hi!"}],
    thread={"type": "create"},
    betas=["message-threads-2026-08-12"],
)
```

The beta goes on every request of the thread, not only the first.